**Can Claude Console sign-in be limited to a single workspace on AWS?**

No. On Claude Platform on AWS, a Claude Console session opened from the service page in the AWS Console covers the whole organization. The permission for this federated sign-in has neither an API route nor a workspace ARN to bind to, so its policy statement is written with `Resource: "*"`. Before granting it, confirm that the principal may see and act on everything in the organization. The IAM action in question is `aws-external-anthropic:AssumeConsole`.